# Who said what in Anthropic's micro1 case study

Three people from micro1, a recruiting company that runs AI technical interviews with Claude, are quoted in Anthropic's case study. Each of them speaks to a different part of the company's work.

**Aruj Mahajan, Lead Engineer**, commented on the model and on building with it. In his words, Claude "stands out for its general intelligence and ability to truly understand technical queries." He also credited the well-presented documentation and the prompting guidelines with helping micro1 get exactly what it wanted.

**Sydney Levin, Head of Partnerships**, spoke about the company behind the model when explaining micro1's choice of Claude: "We really value Anthropic's commitment to ethical standards as a safety-minded research company."

**William Almeida, CRO**, addressed both sides of the hiring process. About recruiters he said, "Our goal is to empower recruiters. We want to 10x their efficiency." About candidates he said, "We want to give everyone a voice. We know that there are tons of talent that can't sell themselves properly, so we give them the opportunity to define the areas they excel at."

Two different multipliers appear in the case study, and they have different owners. The 10x figure is Almeida's, and it refers to recruiter efficiency. The 100x figure is micro1's stated aim as a company: to make every recruiter on the planet 100x more powerful through AI-powered interviewing. The case study adds that micro1's platform frees recruiters to focus on high-value decisions instead of routine screenings.